**Session budget overshoot: what bounds it**

A session budget in Claude Managed Agents (beta) limits new work; it is not an exact stopping point. Model spend beyond the cap is at most the cost of one model request for each thread. The tool calls in that request's response still run as well, and their web searches and running time count toward list cost, the total priced at public list rates. Size the cap with this margin in mind.